**I keep seeing the word "Droids" in connection with Factory. Is that just their name for a code-writing bot?**

Only in part. Droids are the Claude-powered agents of Factory, the autonomous software engineering platform, and writing code is one of several jobs claimed for them. Factory's Claude Marketplace listing says that Droids understand codebases and execute work across planning, coding, review, testing, documentation, incident response and more. So the stated range starts before any code is written, with planning, and extends to handling incidents. The list ends with "and more," so those six kinds of work are not presented as the complete set.